Enterprise Frontier Safeguards (EFS), when a platform grants it through the onboarding steps, reaches only the internal use of a customer who also serves Claude to customers of their own. If that customer is eligible and wants EFS, the platform has them say which requests are internal. The platform then sends those requests through a workspace with EFS on, using a user profile that the onboarding steps set up for internal use and nothing else.